A `fallback_message` entry in `usage.iterations` points to a server-side fallback model, and on a message thread it means that the response was not stored, because a thread keeps one model. Message threads are the beta Messages API feature (header `message-threads-2026-08-12`) for server-held conversations. To go on, send the full conversation, including that response and your next message, in a new request with `"thread": {"type": "create"}`. Keep the server-side fallback beta header on it. The SDK's thread helper performs this step for you.